**Unpacking the new version failed**

A genealogy site's developer is getting an upgrade ready, and the archive extraction exits with an error. They have already adjusted two configuration files in the new directory and wonder whether to rerun only the unpack command.

With self-hosted Claude Managed Agents on Docker Compose, a `tar` failure calls for repeating the whole set of commands that prepare the new release. The order matters, because every run of those commands overwrites the new `.env` and `compose.config.yaml`:

1. Save any edits made to those two files.
2. Fix whatever caused `tar` to fail.
3. Rerun all the preparation commands, staying in the same terminal.

This full rerun applies to `tar` errors. A failure in `keep-names.sh` or `cp` is handled differently: only those two commands are repeated, from the old Compose directory.